Niklas Gustavsson, Spotify's Chief Architect and VP of Engineering, was asked by Anthropic's Boris Cherny on Office Hours what he would advise CTOs and other engineering leaders. His one piece of advice was not to ignore investments in foundational capabilities, including test automation, verification and standardization. "There's a new actor in your code base, but the fundamentals seem to apply equally well," he said. He allowed that the practices might look different and limited the claim to Spotify's own environment.